**How to set an internal help contact on a Claude Team or Enterprise plan**

An internal help contact is the person or team in your organization whom Claude members contact about access, seats and organization-managed features. You need to be a Primary Owner or an Owner to configure it.

1. Find the Internal help contact section.
2. Type an address into the Email field. A shared inbox is allowed, so your IT help desk address works as well as one person's.
3. If you want a name shown too, fill in Name (optional) with the person or team. The limit is 100 characters.
4. Click "Save changes."

**What the Email field accepts.** The value has to be an email address. A link, such as the URL of a help page, is not permitted. The address also can't contain accented characters or non-Latin characters.

**Proofread before step 4.** No confirmation email is sent when you set the contact, so no message will arrive at the address to show whether you typed it correctly. Read the address through once more before you click "Save changes."

**Updating it later.** When the responsible team or its inbox changes, return to the Internal help contact section, edit the fields, and save again.